**Questions and answers on normalization in the data-consolidate skill**

These answers follow `join-keys.md`, a reference file in the data-consolidate skill of the Claude for Manufacturing plugin. Normalization here means reshaping identifiers so that records from different plant systems can be compared.

**When two systems format a key differently, which format wins?**
The source of truth wins, meaning the system designated as the reference for that key. Row count does not decide it. An MES (manufacturing execution system) export may have ten times the volume of the ERP item master, and part numbers are still normalized toward the item master.

**For which keys is the ERP that reference?**
There are four. The part number ties product to production, quality and purchasing, and its reference is the item master in NetSuite or Infor M3. The production work order number connects a production run with output, quality results and cost; in Infor M3 it is the manufacturing order number. The sales order number joins a customer commitment to production and shipping; in Infor M3 it is the customer order number. The supplier ID or vendor number relates purchase orders, incoming material and supplier quality.

**What transformations are applied, and in what order?**
A five-rung ladder runs in sequence: trim leading and trailing whitespace, which manual exports carry constantly; normalize case for comparison only; normalize punctuation; restore lost leading zeros; strip the revision suffix. Aggressiveness rises with each rung, which makes stopping early the safer choice over going further than needed.

**How does anyone see what was changed?**
A hard rule requires every applied normalization to be logged and reportable. The data quality report lists each rule that fired, the number of records affected, and an example before and after. Without that log, an unreported normalization and a bug look the same when a total seems wrong.